Before choosing which Model Context Protocol (MCP) changes to cover in an internal training course, an engineering lead named Amara wants to separate the ones that are fully finished from those that were only agreed on. She has been guessing from how old each proposal looks.

The status column of the SEP index answers this directly. A Specification Enhancement Proposal (SEP) is the primary mechanism for proposing a major change to MCP, and a SEP marked Final has been finalized with its reference implementation complete. That completed implementation is what sets Final apart from Accepted: an Accepted SEP has been accepted but is still waiting for one.

Amara can keep the rows marked Final, such as SEP-2575 (Make MCP Stateless) and SEP-2133 (Extensions), and put any Accepted row on a separate list of proposals whose reference implementation is pending.